Shell completion for the Claude API's `ant` CLI is available in bash, zsh, fish and PowerShell. A zsh user runs `ant @completion zsh > "${fpath[1]}/_ant"` and then either restarts the shell or executes `autoload -U compinit && compinit`. In fish the command is `ant @completion fish > ~/.config/fish/completions/ant.fish`, while bash uses `ant @completion bash > /etc/bash_completion.d/ant`. Each line relies on the same generator, `@completion`, followed by the shell's name.